Suppose a company's launch needs rate limits tailored to its traffic, along with dedicated support and custom terms, and it hopes for a volume discount as well. On the Claude API, all four of these fall under enterprise pricing. Two routes lead to that discussion with Anthropic: contacting sales from the Claude Console, or writing to sales@anthropic.com.